**Q: So I've forked Claude Code Action and I have a small feature in mind. How do the maintainers want me to get from an idea to a pull request?**

The contributing guide for anthropics/claude-code-action gives six steps. First, create a new branch from `main`. Second, make your changes and commit them:

```bash
git checkout -b feature/your-feature-name
git add .
git commit -m "feat: add new feature"
```

Third, run the tests, the type check and the formatting check:

```bash
bun test
bun run typecheck
bun run format:check
```

Fourth, push the branch and open a pull request:

```bash
git push origin feature/your-feature-name
```

Fifth, ensure that all CI checks pass. Sixth, request a review from the maintainers. If the pull request comes from a fork, its checks usually start only after a maintainer approves them.